Signing the session token is the backend's job when a Flutter app joins a Zoom Video SDK session, according to the Zoom plugin in the anthropics/knowledge-work-plugins repository. Once the backend has produced this JSON Web Token (JWT), the app supplies it while building its join configuration. The place it goes is the `token` field of `JoinSessionConfig`, marked in the plugin's Session Join Pattern example by a placeholder string:

```dart
token: '<VIDEO_SDK_JWT>',
```